Who adds the `anthropic-workspace-id` header, turns an AWS region into a base URL, and produces the SigV4 (AWS Signature Version 4) signature when an application calls Claude Platform on AWS? Anthropic's client SDK covers all three through a client made for this platform. Python calls it `AnthropicAWS`, C# calls it `AnthropicAwsClient`, and Go creates it with `anthropicaws.NewClient()`. Teams that plan to adopt it should know that this SDK client for Claude Platform on AWS has beta status.